# Three questions about paying for more on the Claude Platform

**Does re-running failed tasks at higher effort make Claude Opus 5.5 more accurate?**

Slightly, though accuracy is the wrong reason to do it. Effort is the parameter that governs how much a model thinks, calls tools and checks itself. On a SWE-bench Pro subset, running Claude Opus 5.5 at `low` and repeating failures at `high` passed a few more tasks than `high` throughout. A second attempt explains most of that lift: taking the failures of a `high` run and repeating them at `high` reaches about the same score for more money. Adopt the policy for its lower cost.

**Does a larger `max_tokens` cost more when I only need one word back?**

The cap on a response's length is not what you are billed for; you pay for the tokens generated. A short answer still needs room, because thinking counts toward `max_tokens` and many Claude models think by default. If the cap is too small, the response can stop before producing any text. To generate fewer tokens, lower effort, which usually has that effect.

**Is a longer final answer more likely to be right?**

It was not in Anthropic's test of a small agent that triages bug reports, run on an earlier model with the same tools and three runs per format. The one-line format came to $0.49 USD per run and the original two-line format to $0.57, while a memo with six headed sections reached $1.40. Scores against the correct labels fell between 78% and 85%, and the differences were within run-to-run noise. Format moved the price far more than the accuracy.